**I've been converting my schedule to a UTC offset twice a year to follow daylight saving. Still necessary with Claude deployments?**

No. A scheduled deployment in Claude Managed Agents (beta) takes a `timezone` given as an IANA identifier, for example `"America/Los_Angeles"`, and matches the cron expression against literal wall-clock time in that zone. So `"0 20 * * *"` with `America/New_York` fires at 8:00 PM local time whether EST or EDT is in effect.

The exceptions fall on the changeover days. On a spring-forward day, a wall-clock time that doesn't exist, such as 2 AM, isn't triggered. On a fall-back day, a time that happens twice fires twice. An 8 PM schedule is outside the 1–3 AM window where this matters.